**Q: Pre-publish homepage checklist for Linked billing?**

Three items apply to a Linked billing app in the Claude Platform OAuth beta. First, the homepage must be set, either on the **Appearance** tab in the Claude Console or in the **Prove your domain** step of the checklist on the app's page. Second, it has to sit on a domain that belongs to you, because a shared domain from a hosting service doesn't qualify. Third, you need the ability to edit that domain's DNS records, since proving the domain means adding a TXT record. The third item drops away if your organization has already proven the domain.